**Q: Two different reasons show up in our thinking-drop logs, one with "prefix" and one with "model". Which should go in the bug tracker?**

File the prefix one. Both are `reason` values in `input_transformations`, the Claude Messages API response field returned under the `thinking-binding-controls-2026-08-01` beta header. On preserved-thinking models such as Claude Fable 5.2 and Claude Haiku 5.5:

- `prefix_binding_mismatch` means your conversation history changed between requests, for example through truncation or a re-rendered system prompt. Look for the edit in your harness.
- `model_binding_mismatch` means the conversation switched to a model that cannot read the thinking block. That is not a bug in your code.

A dropped block is unbilled in either case.